`cmek_key_disabled` and `cmek_org_unsupported` are error codes that the Compliance API's Download Code Artifact Content endpoint returns to organizations with customer-managed encryption keys. `cmek_key_disabled` arrives in `error.details.error_code` with status `400` and means the key can't be used, for example because it is disabled or revoked; retry once the key can be used again. `cmek_org_unsupported` arrives with status `422` and means the export can't be served for the organization right now. Try again later, and contact Anthropic support if it continues.